**Q: I'm new to hookify and haven't run `/hookify:list` yet. What does its output look like?**

The `/hookify:list` command, part of the hookify plugin in Anthropic's claude-plugins-official repository, opens with a table headed "Configured Hookify Rules". Its columns are Name, Enabled, Event, Pattern and File. Under the table comes a total count split into enabled and disabled rules, which in the command's sample reads "3 rules (2 enabled, 1 disabled)".

A brief preview of each rule follows, giving its event, pattern, message, status and file path. The sample preview is:

```
### warn-dangerous-rm
**Event**: bash
**Pattern**: `rm\s+-rf`
**Message**: "⚠️ **Dangerous rm command detected!** This command could delete..."

**Status**: ✅ Active
**File**: .claude/hookify.dangerous-rm.local.md
```